Dan owns a bicycle repair shop and has never linked his accounting software to Claude. He wants help getting ready for taxes and asks what he must connect first. The `tax-prep` skill in Anthropic's small-business plugin requires a ledger: MYOB, NetSuite, QuickBooks, Xero, or Zoho Books, whichever is connected.

When no ledger is connected, the skill tells Claude to ask for two files before starting: a P&L (profit and loss) export and a payee-level payment export. Dan can supply those and the work can begin. Three other connectors are optional. The skill uses Gusto, PayPal and Stripe when they are connected, and CSV upload otherwise. If Dan takes card payments through Stripe but hasn't connected it, a CSV upload takes its place.